A telecom team deploys its network-troubleshooting agent on self-hosted Claude Managed Agents in Kubernetes. A developer switches the server to the `gateway` provider with `env: { var: LLM_GATEWAY_KEY }`, runs `helm upgrade`, and plans to add the proxy's key afterward. The new server pod doesn't start.

The order is the problem. The key must be in the `cma-server-upstream` Secret before `helm install` or `helm upgrade` runs, because a new server pod doesn't start while the Secret lacks it. With `earlierNames: true` in the server values file, the Secret has another name.

The key is stored under the name that `env` gives, here `LLM_GATEWAY_KEY`, and the server chart passes that variable to the servers. The name takes capital letters, digits and underscores. The chart refuses a name that it or the server uses for something else, such as `HTTPS_PROXY`.